To save time, Rafael cloned only the feature branch of a large repository. Now Claude Code's `/security-review` stops with `fatal: ambiguous argument 'origin/HEAD...'`, and he would rather not clone everything again.

The command diffs his branch against `origin/HEAD`, the local ref recording the `origin` remote's default branch, and he can create that ref by naming the branch:

```text
git remote set-head origin <default-branch>
```

This works whenever the local tracking ref `origin/<default-branch>` exists. In single-branch clones like Rafael's it doesn't exist, so he fetches the default branch first:

```text
git remote set-branches --add origin <branch>
git fetch origin
git remote set-head origin <default-branch>
```

The first two commands add the branch to what his clone fetches and bring it down, and the third creates the ref. He then reruns `/security-review`.